**`append_messages()` versus `set_messages_params()` on the Python tool runner: interchangeable ways to change state, or not?**

Not interchangeable. In the Claude Python SDK's tool runner (beta), they have different effects on the automatic append, the step where the runner adds the assistant message and tool result to its history.

Calling `append_messages()` inside the loop tells the runner that you manage history yourself. It skips the automatic append for that iteration, so include the assistant message and tool result in what you pass.

Calling `set_messages_params()` to change a request parameter such as `max_tokens` leaves history with the runner, which still appends both:

```python
for message in runner:
    runner.set_messages_params(lambda params: {**params, "max_tokens": 2048})
```

TypeScript differs: its `setMessagesParams()` does suppress the append.